**Which workspaces use a federation rule**

An organization that uses workload identity federation (WIF) with the Claude API sometimes needs to know where a particular federation rule is turned on. List Federation Rule Workspaces, one of the beta organization endpoints, answers that question for one rule at a time by listing the workspaces in which the rule is enabled.

The request is `GET /v1/organizations/federation_rules/{federation_rule_id}/workspaces`. Its only path parameter is `federation_rule_id`, a string holding the ID of the rule being inspected. The caller authenticates with an OAuth access token that has the `org:admin` scope.

Two fields make up the response body. The first, `data`, is an array of `BetaFederationRuleWorkspace` objects. The second, `next_page`, is typed as a string or null, and on this endpoint its value is always `null`. In the published example response, an entry in `data` looks like this:

```json
{
  "created_at": "2024-10-30T23:58:27.427722Z",
  "created_by_actor_id": "created_by_actor_id",
  "federation_rule_id": "federation_rule_id",
  "type": "federation_rule_workspace",
  "workspace_id": "workspace_id",
  "workspace_name": "workspace_name"
}
```

The list has a defined boundary. It contains explicit per-workspace enablements and nothing else. A rule can also carry an `applies_to_all_workspaces` field or a legacy single `workspace_id` field, and this endpoint does not report coverage that comes from either of them. For such rules, read those fields on the federation rule itself.